**Locking down the network settings should block web search and Claude in Chrome too, shouldn't it? If not, how do we switch them off?**

It won't block them. The network egress permissions that Claude Cowork respects don't extend to the web search tool or to Claude in Chrome, so each needs its own control. An owner on a Team or Enterprise plan can disable them in two places:

- **Web search:** turn it off for Cowork and Chat in **Organization settings > Capabilities**.
- **Claude in Chrome:** turn it off in **Organization settings > Claude in Chrome**.

The web fetch tool and other MCPs also fall outside egress permissions.